When Anthropic has verified the identity of a plugin's developer, the Claude marketplace shows the developer tier "Verified" for that plugin. One listing with this tier is the plugin from Metricool Software S.L. that brings guided Metricool skills to Claude, which is named Metricool Social Media Management.